# Troubleshooting prompts, blocks and links in Claude Desktop's Browser pane

These entries cover the Browser pane, the tabbed browser in the Code tab of the Claude Desktop app.

**Claude asks for approval although the session is in Auto or Bypass permissions mode.** This is expected on some sites. On financial, high-risk and internal company sites, Claude might ask for your approval even in those two modes, sometimes for each action.

**A permission card appears again after I approved a site.** Check whether Claude moved to a different site. Outside Auto and Bypass permissions modes, a card appears before Claude uses any external site you haven't approved, and approval of one site doesn't extend to another. The card offers **Deny** and up to two allow options.

**No card appears for my own app.** Local dev servers and project files don't need approval.

**An action such as typing on an external page was blocked, and I'm not in Auto mode.** When auto mode is available for the session, its safety classifiers review Claude's write actions on external pages in every permission mode. A flagged action is blocked, or needs your approval after repeated blocks. Claude Code v2.1.345 or later can skip this review in Bypass permissions mode. Auto mode requires Claude Opus 4.6 or later, Sonnet 4.6 or later, Haiku 5.5, or a Fable model.

**Chat links open in the wrong browser.** The dialog shown on your first click of an external link set that preference. Open the Browser pane's **⋯** menu and use **Open links in built-in browser** to change it. If the item isn't there, open **More settings** in that menu. To open a link in your default browser directly, **Cmd**-click on macOS or **Ctrl**-click on Windows.